When a user asks for a code review, a plan for an implementation, an evaluation of an architecture or help with debugging, the Codetenet plugin in the Claude marketplace has a skill intended for that kind of request. By its own description, the skill applies established principles and laws to review or improve both code quality and software engineering decisions. Codetenet includes only this one skill, which is named `software-engineering`.